**Custom classifiers and vendor detection for deployments on Anthropic's API**

Child safety detection is something developers on Anthropic's API can implement on their own infrastructure. It is relevant when a deployment allows users to upload or generate images or videos, or to interact with other users. One route is a custom classifier tailored to the organization's threat model. For many organizations, a vendor or partner solution may be the more practical path, and several providers offer hash-matching or image, video or text classifiers. Anthropic requires no specific vendor.